The tone adaptation rule in the brand-review skill of Anthropic's Marketing plugin says that a brand's voice attributes remain fixed and that tone dials them up or down based on context. The skill illustrates this with a brand that is "bold and warm". For a product launch, that brand dials up boldness, and for an incident response it dials up warmth. Neither attribute disappears in either case; only the balance between them shifts.